**`Claude Opus is not available with the Claude Pro plan`**

This Claude Code error means that the active subscription plan does not include the model that was selected. The message opens like this:

```text
Claude Opus is not available with the Claude Pro plan.
```

To recover, run `/model` and select a model that the plan includes. The page at claude.com/pricing shows which models come with each plan. If the plan was upgraded recently and the error persists, run `/logout` and then `/login` so that the new plan takes effect.